**Showing users what Claude Sonnet 5.5 is doing under adaptive thinking**

To let users read a summary of the notes Claude Sonnet 5.5 writes between tool calls, a client renders each `thinking` block that contains text. With adaptive thinking, those blocks are empty by default, and two changes to the request fill them. The `anthropic-beta` header must include the beta `thinking-display-updates-2026-08-18`. The thinking configuration must also have its display field set to `"updates"`. That field is named `display`, except in Ruby, where it is `display_`, and in C# and Go, where it is `Display`.